**Q: What makes a self-hosted Claude Managed Agents server turn down a scheduled run? I'd like to know the dependency traps in advance.**

Two involve things the run depends on.

The first is ownership. Suppose you create a scheduled deployment with your own sign-in and its runs need another person's subagent, skill, or memory store. Your server saves the deployment, so creation looks fine, but it refuses every run.

The second is a dependency that goes away. When something the schedule uses, such as a vault, is archived or missing, the server refuses the run and also pauses the schedule.

To diagnose a deployment that has stopped starting sessions, list the runs that have errors with the server API key and work from each error.